# Timeline of a clinical-trial-forecast session, including one that ends early

Clinical-trial-forecast is a skill from Anthropic's anthropics/life-sciences repository that runs in Claude Science and estimates a registered trial's probability of success. A run can take from about an hour to most of a day. This timeline follows what happens on the user's computer, according to the skill's README.

**At the start.** The app asks for the run folder, the directory holding the trial's uploads and outputs, and the user chooses Read & write. No other folder should be granted. The agents will write code and execute it on this computer, inside the Claude Science sandbox, and the sandbox together with the granted folders sets what that code can do.

**While the agents work.** The material they read is sent to Anthropic. If the user has allowed a web search or a connector, that service receives the agents' queries. Meanwhile, the skill's scripts save files to the run folder as plain files without encryption.

**At a normal finish.** The workflow stops its simulation jobs, the background processes it launched.

**After an early end.** A job can keep running when the session stops before the workflow finishes. This command finds it:

```
ps axww | grep "bg.py _run"
```

The next command stops it, with the job's process ID in place of `PID`:

```
kill -- -PID
```

The simulation that the job started is stopped along with it.